Generating Pact tests, reviewing them, running consumer coverage, maintaining a PactFlow workspace, building a Pact client library and driving Bi-Directional Contract Testing are six jobs that each have a dedicated agent in one Claude marketplace plugin. In that order, the agents are pact-generator, pact-reviewer, pact-coverage, pact-maintainer, pact-implementor and bdct-tester. They are the six agents included in the Swagger Contract Testing plugin.